Curating a computer vision dataset can involve checking its quality, removing duplicates, analyzing the balance between classes, auditing annotations and dividing the data into train/val/test splits. An 8-phase dataset curation pipeline covers these steps. It is one of the core data skills of the FiftyOne plugin for Claude, which is built on Voxel51's open-source FiftyOne platform.